An experimental extension repository is, in the terms of SEP-2133 (the Final-status Model Context Protocol extensions proposal created 2025-01-21), a repository in the official modelcontextprotocol GitHub org whose name starts with `experimental-ext-`. One example is `https://github.com/modelcontextprotocol/experimental-ext-interceptors`. Any maintainer MAY create such a repository, either while the associated SEP is still a draft or before a SEP has been submitted at all.